`LanguageModelSession` is the API in Apple's Foundation Models framework that drives both Apple's on-device model and Claude, the latter through the beta Swift package Claude for Foundation Models. Changing from one to the other takes only a different `model:` argument. The on-device model is fast, private, and works offline, though it is sized for lightweight tasks. Claude is the one to escalate to for larger context, frontier reasoning, or server-side tools like web search and code execution.

```swift
let session = LanguageModelSession(model: model)
```